Priya maintains an older internal tool server. A colleague told her that starting Claude Code with one extra setting would keep it working the old way, and she wants to know what that setting costs her.

Her server connects over the Model Context Protocol (MCP), the open standard that links Claude Code to external tools. On Claude Code v2.1.323 or later, the environment variable `MCP_SDK_GENERATION=v1` runs the v2 MCP client runtime in compatibility mode:

```
MCP_SDK_GENERATION=v1 claude
```

Compatibility mode uses the earlier handshake, from before protocol revision 2026-07-28, and it applies weaker sign-in checks. The risk is concrete: a sign-in can complete during an authorization server mix-up attack, and Priya's credentials can cross the network unencrypted. She should remove the variable as soon as her servers work without it.